The plugin-dev mcp-integration skill describes four types of Model Context Protocol (MCP) server for Claude Code plugins. They are stdio, which is a local process; SSE, or Server-Sent Events, set with `"type": "sse"`; HTTP, for REST APIs, set with `"type": "http"`; and WebSocket, for real-time communication, set with `"type": "ws"`. In the skill's examples, stdio entries use `command`, `args` and `env` and carry no `type` field. The other three pair `type` with a `url`.